**`CLAUDE_CODE_SKIP_MANTLE_AUTH`**

`CLAUDE_CODE_SKIP_MANTLE_AUTH=1` disables client-side authentication for Mantle, the Amazon Bedrock endpoint that serves Claude through the native Anthropic API shape. With it set, Claude Code sends requests without SigV4 signatures or `x-api-key` headers. It is intended for organizations that route model traffic through a centralized LLM gateway which injects AWS credentials server-side. Set it with the variable that enables Mantle and the gateway's URL:

```bash
export CLAUDE_CODE_USE_MANTLE=1
export CLAUDE_CODE_SKIP_MANTLE_AUTH=1
export ANTHROPIC_BEDROCK_MANTLE_BASE_URL=https://your-gateway.example.com
```